An MCP tool that comes without descriptive text cannot be declared as is when it is wrapped as a custom tool in Claude Managed Agents (beta). The developer has to supply some text, since neither omitting it nor passing an empty string fits the API's rules. One Python approach reuses the name of the MCP tool object `tool`:

```python
"description": tool.description or tool.name,
```

That expression fills `description`, a mandatory field on every custom tool.